`create`, the file-writing command of the Claude API memory tool, is described to Claude as one that "creates or overwrites" a file. A client-side memory handler should therefore be ready for `create` requests whose path already holds a file. Two responses are acceptable. The reference behavior is to leave the file alone and return `"Error: File {path} already exists"`. Replacing the existing contents is a valid implementation choice as well, so the developer picks which one the handler follows.